Setting a property, installing a package, and generating a texture are the three actions reflected in the tool names on one Claude marketplace listing. The exact names are Generate Texture, Install Lens Studio Package, and Set Lens Studio Property. All three belong to the Lens Studio extension, an agentic AI system for working on Snapchat and Spectacles Lenses.